A former nurse in her first week of law school feels that professors' questions come from nowhere and asks whether they follow any order. According to the cold-call-prep skill in the Law Student plugin (anthropics/claude-for-legal), professors cold-call, or question students without notice, in recurring patterns. The skill sorts these into five categories: Facts, Holding/rule, Reasoning, Application/hypos (hypotheticals) and Policy/theory.

For a given reading, it has Claude pick 6-10 questions across those categories and rank them by likelihood of being asked first. Its stated basis for the ranking is that Facts usually go first, then Holding, then the harder categories. The word "usually" matters, because the skill also notes that it predicts patterns and that an actual cold-call can go anywhere.